**Does being an admin mean my token will work for EFS storage requests?**

*I hold the admin role in our Anthropic organization. Is any access token of mine enough to register our S3 bucket over the Admin API?*

The role covers only half of the requirement. Admin API requests for customer-owned storage, the Enterprise Frontier Safeguards (EFS, beta) feature that keeps a workspace's Sealed Safety Data in your own bucket, need an access token that carries the `org:admin` scope. The account that owns the token must also have the admin role. You already meet the second condition, so get a token with that scope and place it in `ANTHROPIC_AUTH_TOKEN`:

```bash
export ANTHROPIC_AUTH_TOKEN="<org:admin access token>"
```

For the `ant` CLI or an SDK, also unset `ANTHROPIC_API_KEY`. The token is short-lived.